Yuki found a community MCP server that analyzes source code. She wants it to read her project folder without changing files or reaching the network, and she doesn't fully trust its author.

A stdio server connected through `mcpdo`, the experimental client in `@modelcontextprotocol/inspector`, runs with her full user privileges. The way to contain it is to make the stdio command a container:

```bash
mcpdo connect @sandboxed -- docker run -i --rm --network none -v "$PWD:/work:ro" <server-image>
```

This example turns networking off and mounts the current directory read-only at `/work`. Yuki should adjust the network and mount flags to what the server needs. The `@sandboxed` argument names the connection; without it, the connection would be named `docker`. She then uses the name in later commands:

```bash
mcpdo @sandboxed tools/list
```